Blocking by sensitivity label is a control that organizations have over Claude's Microsoft 365 connector when work or school accounts are in use. It applies to two kinds of content, files and email, and the organization blocks them according to the label they carry. The decision belongs to the organization, and the guidance for it is titled "Block content by sensitivity label."